**How to prepare a customer for a first link in Linked billing**

Before a customer can pay for Claude API usage through Linked billing, a beta Claude Platform OAuth feature, you need a user profile to link and a working start to the approval flow. The approval creates a connection between the customer's Claude organization and that profile.

**1. Pick the profile.** Each organization can be linked by one profile only. Suppose your product tracks four analysts from the same firm, each with a profile. Anthropic's recommendation is to create a fifth profile for the firm's organization and link that one.

**2. Set the access type if you resell.** An organization that resells API access includes this field when it creates the customer's profile:

```json
"access_type": "passthrough"
```

If the field is omitted, the result is an `application` profile.

**3. Tell the customer what they're approving.** Show, beside the button, which account in your product they're linking. Explain that the approver needs the Admin or Billing role in their Claude organization, and ask them to check the Claude account that the approval page displays.

**4. Start the approval.** The flow begins with the pushed authorization request. Redirect the browser only after that request succeeds; when it fails, don't redirect.

**5. Report the result accurately.** After the code exchange, tell the customer that they're linked, not that billing is active. An organization can link before Anthropic can bill it, for example before it has billing set up.